The anthropics/k12-teacher-skills rubrics can be run with an LLM as judge, meaning a language model does the scoring. Doing so takes some manual setup, or the rubrics can be fed into an existing eval harness. There are two steps. First, start with a set of lesson materials, which the repository's skills can generate. Second, pass an LLM the materials, the associated rubric CSVs and a judge prompt instructing it to score each criterion as `0` or `1`.